**Q: Wouldn't Optiver have done its C to C++ rewrite anyway, just more slowly, without Claude Code?**

Not according to David Gross, Optiver's Head of Options Technology. Speaking about the rewrite of a large options trading system from C into C++, which involved roughly 10 million line changes, he said in Anthropic's case study: "Claude Code made this migration possible."

He went on: "We would simply never have started such a massive project without it. To this day, this remains by far the largest codebase transformation we've undertaken." By his account, then, the trading firm would not have begun the project at all.